**`client.beta.organization.users`: retrieve, update and list (Anthropic Python SDK, beta)**

`client.beta.organization.users` is the beta resource for the users of an organization. `retrieve(user_id)` sends GET /v1/organizations/users/{user_id}, and `update(user_id, **params)` sends POST /v1/organizations/users/{user_id}. Both return a `BetaOrganizationUser`. `list(**params)` sends GET /v1/organizations/users and returns `SyncPage[BetaOrganizationUser]`. In the example, `client` is an SDK client and `params` holds the request parameters.

```python
client.beta.organization.users.retrieve(user_id)
client.beta.organization.users.update(user_id, **params)
client.beta.organization.users.list()
```